**What did GC AI say it needed from an AI model?**

Clear, structured output that a lawyer can check fast. Cecilia Ziniti, Co-founder and CEO of GC AI, a Claude-powered platform for in-house legal teams, put it this way in Anthropic's case study: "We needed models that could produce clear, structured outputs that lawyers could review quickly and integrate into their work." She described trust as the foundation of that requirement. By her account, it means trust in the process and the sources, minimizing hallucination (a model making things up), and enabling the lawyers and legal teams in the loop to verify results and work at their own speed.